Priya manages a small dental supply distributor and can spare one slow afternoon this month for training. Before she blocks her calendar, she wants to know how long a course will take, whether she will be tested, and whether she will have anything to show for it.

For the Claude Academy course "AI Fluency for small businesses," the answers are short. The course runs about 3.5 hours and includes 1 quiz. Learners earn a completion badge at the end. The badge comes in the final part, "Putting it all together," where participants build a repeatable AI-augmented workflow, write a short AI use policy, and plan their next steps. Priya should therefore set aside roughly three and a half hours and carry on through that last part to earn the badge.